A volunteer who moderates a forum for Model Context Protocol (MCP) server builders wants to pin an answer to a recurring question: if the person leading the project quits, does the whole community vote on a replacement?

The answer is in SEP-2085, Governance Succession and Amendment Procedures, a Process proposal created 2025-12-05 that reached Final status. It considered filling a vacant Lead Maintainer seat through an open election and rejected the idea as potentially disruptive and slow during critical transition periods. Under the accepted design the successor is appointed: the remaining Lead Maintainers choose, or, if none remain, the Core Maintainers choose by majority vote within 30 days.

She can pin that summary with one caveat. SEP-2085 is preserved as a historical record of the design as accepted, so changes made after finalization are not reflected in it.